# Strategy, Outcomes and Fees: Three Proposal Sections Compared

In Anthropic's anthropics/financial-services repository, the `investment-proposal` skill sets out what Claude puts in each section of a proposal for a prospective client. The three middle sections answer different questions.

| Section | Question it answers | Contents |
|---|---|---|
| Proposed Investment Strategy | What does the firm recommend? | Asset allocation with rationale; how it maps to goals and risk tolerance; vehicles (ETFs, mutual funds, individual securities, alternatives); tax-aware strategy (asset location, tax-loss harvesting) |
| Expected Outcomes | What might result? | Conservative, moderate and optimistic growth scenarios; Monte Carlo probability of meeting goals; income projections; risk metrics (max drawdown, volatility); comparison to the current portfolio |
| Fee Structure | What does it cost? | Advisory fee schedule; underlying fund expenses; total all-in cost estimate; comparison to industry averages; value proposition, or what the client gets for the fee |

A Monte Carlo probability is one estimated by simulation, and max drawdown is the largest fall from a peak.

Some items carry conditions. Income projections appear if the prospect is focused on retirement or income. The comparison to the current portfolio appears if that portfolio is known. The fee schedule is tiered if applicable. The strategy section also supplies a table template, with the columns Asset Class, Allocation, Vehicle and Rationale.

The skill's notes apply to the whole proposal. It should refer to the prospect's specific situation so that it feels personalized, not templated. It should not oversell performance, but should set realistic expectations and emphasize process. Disclaimers are always included, such as that projections are hypothetical and one about past performance. Compliance must review the proposal before it is presented to prospects, and the skill advises following up within 48 hours with the proposal and a clear next step.